No value of `stop_reason` is an error in the Claude Messages API. The field belongs to the body of a successful response, one that contains a message, and it indicates why generation stopped normally. Even `refusal`, when returned by safety classifiers, arrives as a regular HTTP 200 response. Errors are a separate category, with 4xx or 5xx status codes and error details.

```json
{
  "type": "message",
  "role": "assistant",
  "stop_reason": "end_turn",
  "stop_sequence": null,
  "stop_details": null
}
```